Practicing Agent Battle at home runs a local event server and a cloudflared quick-tunnel, and either can fail. A tunnel problem is treated as transient: run `./setup.sh` again, and if `/tmp/cloudflared` is a zero-byte file, remove it so `tunnel.sh` fetches a new copy. A local event server problem, logged in `/tmp/event-local.log`, usually traces back to `npm install` not having been run in the `event` directory. The `/cwc-setup` playbook in anthropics/cwc-workshops lists these SOLO mode errors as `tunnel failed` and `event server failed`.